**Lambda today, ECS next quarter: which Workload Identity Federation method should I pick for Claude?**

*I want our Lambda function to call the Claude API through Workload Identity Federation. We may move it to ECS later. Which method does Anthropic recommend on AWS?*

Use AWS STS `GetWebIdentityToken`. Under Workload Identity Federation (WIF), an AWS workload authenticates to the Claude API by exchanging an OIDC identity token that AWS has signed, and `GetWebIdentityToken` is the recommended way to get that token. The call works wherever the workload has AWS credentials, which means Lambda, EC2, ECS, and EKS. Your planned move from Lambda to ECS stays within that list, so the same method applies on both.